With a proxy listening at `http://localhost:8888`, a Node.js program can direct its Anthropic TypeScript SDK requests there by wrapping the address in an agent object. The agent class comes from `undici` 7 (`npm install undici@7`), because version 8's agent is incompatible with the built-in `fetch` under Node.js 22 and 24.

```typescript
import * as undici from "undici";

const proxyAgent = new undici.ProxyAgent("http://localhost:8888");
const client = new Anthropic({
  fetchOptions: { dispatcher: proxyAgent }
});
```

Proxy options in this SDK differ by runtime and are always passed in `fetchOptions`. Node.js takes the agent under the key `dispatcher`.